Portability favors one API when Claude's `web_search` and `web_fetch` tools must be limited to certain hosts. Managed Agents is missing from the listings for Microsoft Foundry and Claude Models on Google Cloud (Google managed). Those two platforms, along with the Claude API, Claude Platform on AWS, and Claude Models on Google Cloud (Anthropic managed), all list domain filtering as Available through the Messages API, making it the only API covered on all five.